# Four misconceptions about running a self-hosted Claude Managed Agents server

**"With `store.allow_unencrypted_credentials: true`, the encryption key is always optional."** The key, `store.credentials_encryption_key`, encrypts credentials stored in a PostgreSQL database. The flag lets some servers start without it and keep credentials in plain text, but four situations still demand a key: the database has had one at any point, the deployment uses Docker Compose, `git.allowed_hostnames` is set, or OAuth credentials are stored without a secret manager. Generating a replacement does not recover anything either. Once the only copy of the key is lost or overwritten, the credentials that it encrypted are gone.

**"A Kubernetes install with no key can skip the Secret entry."** The Secret that holds the server's keys has to contain an entry named `CMA_STORE__CREDENTIALS_ENCRYPTION_KEY`. An empty value is acceptable, but a missing entry is not.

**"Leaving `inference.metadata.user_id` unset removes `metadata.user_id` from model calls."** Without the setting, the server sends the label `cma-server`. The field has no off switch, so a provider or proxy that rejects it makes every model call fail. The setting (`CMA_INFERENCE__METADATA__USER_ID`) is available with `anthropic`, `foundry`, and `gateway` with `format: anthropic-messages`, and its value appears in the startup log.

**"The creator headers can authorize a caller."** `inference.headers` adds request headers to model calls, and a header can take its value from `creator_subject` or `creator_issuer`. The first is the session creator's single sign-on subject, and the second is the `issuer_url` of that creator's identity provider. With the server API key, they are `server` and `cma`. Both exist for metering at your own model gateway, not for granting access, and the server leaves them off calls to an inference provider's own hostname. Because a subject may be an email address, the gateway should strip both headers before forwarding.